Developers working with a Claude Mythos model find their model-specific prompting advice by matching version numbers with the Claude Fable line. Someone writing prompts for Claude Mythos 5.1 turns to the guide for Claude Fable 5.1. For Claude Mythos 5 the counterpart is Claude Fable 5, and for Claude Mythos 5.2 it is Claude Fable 5.2. Anthropic names these guides "Prompting Claude Fable 5," "Prompting Claude Fable 5.1" and "Prompting Claude Fable 5.2."